**My call to Claude came back with nothing in `content`, but no exception was thrown. Is the SDK swallowing an error?**

Probably there was no error to swallow. When a request to the Claude API is declined, the result is a refusal, and a refusal is delivered as a successful HTTP 200 response with `stop_reason` set to `refusal`. If the refusal happens before any output has been produced, the `content` array is empty, which matches what you are seeing. The relevant fields look like this:

```json
{
  "stop_reason": "refusal",
  "content": []
}
```

Change the order of your checks: look at `stop_reason` first, handle the `refusal` case, and read `content` only after that. Error handling alone won't catch these responses, because the status code is 200.